Arjun is a data analyst building a weekly report on how his company uses Zoom. He wants to know where the usage numbers are and whether pulling them involves any write calls.

They belong to the Dashboards tag of the Zoom Accounts API. In the Accounts reference of the Zoom plugin, a partner-built Claude plugin in the anthropics/knowledge-work-plugins repository, all 26 Dashboards operations are `GET` requests, and every path begins with `/metrics`. They cover chat, client feedback and versions, CRC port usage, meetings, webinars, meeting quality and Zoom Rooms. A few of them:

```
GET /metrics/chat
GET /metrics/meetings
GET /metrics/webinars
GET /metrics/zoomrooms
```

Since no Dashboards operation uses `POST`, `PATCH`, `PUT` or `DELETE`, Arjun's reporting job needs only `GET` calls against `https://api.zoom.us/v2`.